Talking to Claude aloud is not exempt from a plan's usage limits. Each spoken conversation is counted against the regular limits that come with the user's subscription plan, so a long talk with Claude uses up part of that allowance. The rule applies to voice mode, which is in beta and can be used on every plan from the web, Claude Desktop, or the mobile apps.